A Python MCP server set up in Claude Code can be missing `requests` even though pip installed that package on your computer. The reason is that the server runs in a temporary environment, and a pip install elsewhere doesn't put the package there. The environment is created by `uvx`, which you get by installing uv, a Python package manager from Astral. To include the extra package, place `--with requests` after `uvx` in the start command:

```bash
claude mcp add --scope user rooms -- \
  uvx --with requests --from "mcp[cli]==2.4.0" mcp run /path/to/server.py
```